Nine kinds of tool can be connected for life science work in Anthropic's knowledge-work-plugins repository on GitHub: lab platform, AI research, journal access, data repository, drug targets, chemical database, clinical trials, scientific illustration and literature. These nine connector categories are defined in CONNECTORS.md of the Bio-Research plugin, found in the repository's bio-research folder, where each one is paired with a `~~` placeholder like `~~journal access`.